**Cloud scheduled tasks and local-only skills in Claude Code**

A cloud scheduled task starts each run as a fresh cloud session, and cloud sessions don't read `~/.claude/skills/`, the personal skills folder on your machine. If the task invokes a skill that exists only in that folder, Claude Code reports that the skill was not found. A personal skill can be made available to cloud sessions by enabling it for your claude.ai account or by committing it to the repository's `.claude/skills/`.